**A PreToolUse hook errors, but the Code Mode script's tool call is not refused**

An erroring PreToolUse hook stopped refusing the tool calls of Code Mode scripts in Claude Code 2.1.329, released November 19, 2026. The change brought Code Mode in line with behavior outside it. Anyone who relies on a command, HTTP or MCP tool hook to refuse the call when the hook itself fails has to opt in on that hook, by setting `"onFailure": "block"`.